**Q: CKAN MCP Server: how many tools, and which ones for datasets?**

The Claude marketplace listing for CKAN MCP Server, a plugin for exploring CKAN-based open data portals such as data.gov, names 20 tools. Four of them are dataset and resource tools:

- `ckan_package_search`
- `ckan_find_relevant_datasets`
- `ckan_package_show`
- `ckan_list_resources`

These four open the tool list, in that order. Two use the word "package" in their names, one uses "datasets" and one uses "resources". The other 16 tools include those for organizations, groups, tags and DataStore queries. The listing also says that the server offers advanced dataset search with Solr syntax and complete metadata access.